Claude Models on Google Cloud comes in two offerings, and both list preserved thinking for the nine models that have it on the Claude API: Claude Fable 5.2 and 5.1, Claude Mythos 5.2 and 5.1, Claude Opus 5.6 and 5.5, Claude Sonnet 5.6 and 5.5, and Claude Haiku 5.5. Preserved thinking decides which earlier thinking blocks a model can use. The offerings differ by API: Anthropic managed lists it for the Messages API and Managed Agents, and Google managed lists it for the Messages API only.